**Questions and answers: following one delegation in the Claude Agent SDK**

The answers use the `financial-analyst` subagent from the Claude Cookbook's chief of staff agent, a Python example published September 12, 2025. A subagent is a specialist agent that a main agent invokes with the Agent tool.

*How does the main agent know that this subagent fits a question?*
The subagent's description helps it decide. Description is one of three frontmatter fields, alongside name and tools, in the markdown file `.claude/agents/financial-analyst.md`. That same file contains the subagent's system prompt.

*What does the Agent tool call contain?*
Three parameters appear in it: `description`, `prompt` and `subagent_type`. A hiring question yields a call such as:

```json
{
  "description": "Analyze hiring impact",
  "prompt": "Analyze the financial impact of hiring 5 engineers...",
  "subagent_type": "financial-analyst"
}
```

*Is the `description` parameter the same as the frontmatter description?*
No. The parameter in this call labels the current job ("Analyze hiring impact"), whereas the frontmatter field helps the main agent know when to invoke the subagent.

*Where does the subagent run, and what happens afterward?*
The Agent tool executes it in a separate context. Its results go back to the main agent, which carries on processing.

*Can work done in that separate context be recorded?*
Yes, with hooks, which are scripts triggered automatically around tool calls. In this example, if the analyst invokes the `hiring_impact.py` script, the event is written to `chief_of_staff_agent/audit/tool_usage_log.json`. The example configures its hooks in `.claude/settings.local.json`, so an explicit `setting_sources` list in `ClaudeAgentOptions` has to include `"local"`.